**Design note: models and context in Claude Code projects**

A Claude Code project has two kinds of participant. The coordinator is Claude in the project conversation, which routes the work you send. Threads are the parallel sessions that do the tasks. Projects are in public beta on Pro, Max, Ultra, Team, and Enterprise plans.

**Model selection is split by role.** **Project settings > General** has one setting for each participant. **Threads** sets both the model and the effort level for new threads. **Coordinator** sets the model for Claude in the project conversation.

**Exceptions don't need a settings change.** The **Threads** setting applies to new threads, and there are two ways to depart from it:

* For a single task, ask for the model in the task itself, for example "Do this task with a smaller model".
* For a thread that is already running, use that thread's model picker.

**Claude manages context in both places.** Threads compact automatically. The project conversation doesn't draw on its full history. It works from recent messages, recent threads, and project memory. A decision mentioned early in a long-running conversation is therefore not something to leave in the scrollback, and anything Claude should remember belongs in project memory.

**A thread can still hit its limit.** Automatic compaction doesn't remove the ceiling on one thread's context. When a thread outgrows it, the thread shows the message "Claude ran out of context on this turn".